Organizations that want to build with Claude models through their own Azure account gained a generally available way to do so when Anthropic announced the Azure-hosted release of its models in Microsoft's Foundry platform. The announcement said that availability began on the day it was published, and the product is called Claude in Microsoft Foundry.